Each night, a job at a fishing supply wholesaler should pull a file from the Claude API and leave it in a folder for the morning shift. The download call succeeds, yet the folder is empty, because nothing writes the content anywhere.

In the Anthropic C# SDK, `client.Files.Download` returns an `HttpResponse`. Read it as a stream with `ReadAsStream`, then copy that stream to the destination with `CopyToAsync`:

```csharp
using System.IO;
using Anthropic;
using Anthropic.Models.Files;

AnthropicClient client = new();

FileDownloadParams parameters = new() { FileID = "file_011CNha8iCJcU1wXNR6q4V8w" };
var path = "/home/user/documents/report.pdf";

using var response = await client.Files.Download(parameters);
using var contentStream = await response.ReadAsStream();
using var fileStream = File.Open(path, FileMode.Create);
await contentStream.CopyToAsync(fileStream);
```

The response and both streams are declared with `using`. A file is only one possible target: `CopyToAsync` accepts any .NET `Stream`, so the same lines work if the job later sends the content somewhere other than disk.